**`group_by[]=actor&actor_types[]=user_actor`**

This parameter pair is how the beta Usage and Cost Analytics API replaces the legacy Claude Enterprise `user_usage_report` and `user_cost_report`, which return one row per user. An actor is the identity behind a request. `group_by[]=actor` splits the results by that identity, and `actor_types[]=user_actor` limits them to users. Without the filter, the response also contains rows for non-user identities and an `actor: null` row for unattributed usage.

```
group_by[]=actor&actor_types[]=user_actor
```